**Q: Am I right that the Java LSP (Eclipse JDT.LS) plugin for Claude Code can show which methods call which?**

Yes. Call hierarchy, a view of the calling relationships between methods, is one of the navigation features that the plugin's Claude marketplace listing names. Two others appear beside it: type search, for finding Java types, and code outline, which shows the structure of the code. The plugin gets these features by integrating the Eclipse JDT Language Server, a language server for Java, with Claude Code, and the listing counts them as part of its real-time code intelligence.